# Runbook: rolling traffic back from Claude Fable 5.2

Use this when a Messages API service upgraded to `claude-fable-5-2` has to return, wholly or in part, to Claude Fable 5 or Claude Opus 5.5.

**Know what a rollback costs.** Upgrading and rolling back aren't symmetric. A conversation that went from `claude-fable-5` to `claude-fable-5-2` carried its reasoning along, since Claude Fable 5.2 reads Claude Fable 5's thinking blocks. Going back, Claude Fable 5 can't read what Claude Fable 5.2 produced, and turns routed to Claude Opus 5.5 likewise proceed without those blocks.

**Step 1. Switch the model and send the history as it is.** You don't need to delete thinking blocks by hand. Whether the move comes from a router switch, a client-side retry or a classifier refusal fallback, the API removes the blocks the receiving model can't read. The request succeeds, and the removed input tokens aren't charged.

**Step 2. Keep conversations on their account.** If the rollback also shifts stored conversations to another account while they remain on Claude Fable 5.2, they lose reasoning for a separate cause: the API drops Claude Fable 5.2 thinking blocks produced by a different account. Use the producing account or one linked to it.

**Step 3. Leave the remaining Claude Fable 5.2 sessions unedited.** Changing `system`, `tools` or earlier messages and then returning thinking blocks fails Claude Fable 5.2's prefix check with a 400 error. Deliver new instructions or tool changes through mid-conversation system messages, on platforms that have them. Reduce context with server-side compaction or context editing.

Step 3 is for code that builds `messages` itself. Sessions whose history is handled by Claude Code, claude.ai, Claude Managed Agents or the Claude Agent SDK need nothing there.